`TraceContextTextMapPropagator`, imported from `opentelemetry.trace.propagation.tracecontext`, is the Python class for connecting Claude API spans to your own OpenTelemetry traces when the Anthropic SDK is not making the call, as with raw HTTP or another client. Its `inject(headers)` method writes the active span's trace context into the request headers by adding `traceparent`.

```python
import os

from opentelemetry import trace
from opentelemetry.trace.propagation.tracecontext import TraceContextTextMapPropagator

tracer = trace.get_tracer("my-service")

with tracer.start_as_current_span("call_claude"):
    headers = {
        "x-api-key": os.environ["ANTHROPIC_API_KEY"],
        "anthropic-version": "2026-10-21",
        "content-type": "application/json",
    }
    TraceContextTextMapPropagator().inject(headers)
```